Authorizing users and managing their tokens, calling Zoom's meeting and user endpoints, and receiving notice when a user deauthorizes the app are three separate jobs in a SaaS integration with Zoom. The SaaS OAuth guide in the partner-built Zoom plugin, from Anthropic's knowledge-work-plugins repository, assigns each job to a plugin skill. Authorization, tokens and PKCE go to the primary skill, `oauth`. API endpoints go to `zoom-rest-api`, and deauthorization notifications go to `webhooks`. The guide marks `oauth` and `zoom-rest-api` as required, while `webhooks` is listed among the skills used.